To register exhibitors for trade fairs, a developer built an agent that fills in web forms through three functions of her own design for opening pages, clicking and typing. She is deciding whether to keep polishing them.

The Claude API already offers `browser` for controlling a browser. It is an Anthropic-schema tool, along with `memory`, `bash`, `text_editor` and `computer`, and these schemas are trained-in. Claude has been optimized on thousands of successful trajectories that use these exact tool signatures. It calls them more reliably and recovers from errors more gracefully than it would with a custom tool doing the same thing.

Her home-made functions give up that benefit, while the published schema is the interface Claude already expects. Switching leaves execution with her: the response carries a `tool_use` block, her application drives the browser, and it sends back a `tool_result`.